**`ed25519` and `ecdsap384` are not interchangeable**

`ed25519` and `ecdsap384` are algorithm names that can appear in the `k=` field of a proof record, the `v=MCPv1; k=...; p=...` text that a domain publishes for domain-based authentication to the official MCP Registry (in preview). A timestamp signed with Ed25519 fails verification against an `ecdsap384` record. The reverse fails too: an `ecdsap384` signature is rejected against an `ed25519` record. Both `mcp-publisher login dns` and `mcp-publisher login http` are subject to this, so the `--algorithm` flag and the record need to name the same algorithm.